Sofia's bot runs on a headless Linux server with no microphone, camera or speakers. She wants it to speak audio her code produces and show video her code draws. She assigned her custom devices after the bot was already in the session.

The order is her problem. In the Zoom Video SDK for Linux, per the Zoom plugin in anthropics/knowledge-work-plugins, virtual devices must be set in the session context before joining. Three fields cover her needs: `virtualAudioMic` injects custom microphone audio, `externalVideoSource` injects custom video, and `virtualAudioSpeaker` provides a virtual speaker for headless setups. She fills them in first and only then joins:

```cpp
session_context.virtualAudioMic = new MyMic();
session_context.externalVideoSource = new MyVideo();
session_context.virtualAudioSpeaker = new MySpeaker();
sdk->joinSession(session_context);
```

`MyMic`, `MyVideo` and `MySpeaker` stand for her own classes.